**Q: A user is already signed in to my MCP connector in Claude, but their token only allows reading orders and now they want to change one. Do I just have to fail the call?**

You can ask Claude to re-authorize them instead. The MCP specification calls this the Step-Up Authorization Flow. From the gate in your HTTP handler that checks tool calls, return `403 Forbidden` with a `WWW-Authenticate` challenge that names the scopes:

```http
HTTP/1.1 403 Forbidden
WWW-Authenticate: Bearer error="insufficient_scope", scope="orders:write"
```

Claude prompts the user to re-authorize and, once they consent, retries the same tool call with the new token. The `error="insufficient_scope"` part is essential: a `403` triggers re-authentication only when it carries that challenge, and Claude surfaces any other `403` as a terminal error.